Skills, agents, and commands in Claude Code can be checked even where no plugin or marketplace manifest exists. Point at a folder called `skills`, `agents`, or `commands`, and its own files are validated. With a folder called `.claude`, the three folders of those names within it are validated. Any other folder, such as a project root, has those three looked up beneath its `.claude`. This name-based selection is what `claude plugin validate` applies to a directory that has no manifest.

```bash
claude plugin validate .claude/skills
```